# How to run the guided demo in agent-sdk-workshop

Anthropic's agent-sdk-workshop repository includes a guided demo in `01-guided-demo` that teaches the Python Claude Agent SDK through repetition. You run one agent four times on one job, a pre-meeting briefing on a fictional company, and flip a single switch between runs. The agent guesses at Stage 0. By Stage 3 it searches data sources, hands fact-checking to a sub-agent and remembers your preferences from the last session.

**1. Check the switches.** `config.py` is the only file you edit. Its three boolean switches, among them `ENABLE_TOOLS` and `ENABLE_SUBAGENTS`, all default to `False`.

**2. Start the agent** from the repo root:

```bash
./workshop demo
```

Running `python 01-guided-demo/agent.py` does the same thing.

**3. Press Enter at the prompt** to accept the default request, a briefing on Tinplate Merchant Systems.

**4. Read the baseline configuration.** With every toggle off, `build_options()` in `agent.py` returns:

```python
ClaudeAgentOptions(
    model="claude-sonnet-4-6",
    system_prompt=BASE_SYSTEM_PROMPT,
    mcp_servers={},
    allowed_tools=[],
    agents=None,
    hooks=None,
    permission_mode="bypassPermissions",
)
```

**5. Flip one switch and run again.** Each stage adds a primitive, meaning a basic building block of the SDK:

| Stage | Topic | Primitive |
|---|---|---|
| 0 | Basic chat | `ClaudeSDKClient` + `system_prompt` |
| 1 | Tools | `@tool` + `create_sdk_mcp_server` |
| 2 | Sub-agents | `AgentDefinition` + the `Task` tool |

Set `ENABLE_TOOLS = True` for Stage 1 and `ENABLE_SUBAGENTS = True` for Stage 2, repeating the same request so that the briefings can be compared.